`messages.parse(stream=True)` is no longer valid in v1 of the Anthropic Python SDK. The `parse()` method always performs a non-streaming request, and its `stream` argument never worked, so v1 removed the argument from `messages.parse()` and `beta.messages.parse()`. When migrating from `0.x`, replace such calls with `messages.stream(...)`, which supports the same structured output types.

```python
with client.messages.stream(..., output_format=Order) as stream:
    for event in stream:
        ...
    order = stream.get_final_message().parsed_output
```